To simplify local testing of a recipe-costing agent, a meal-kit developer switches off the outbound proxy in the config and leaves the neighboring lines in place. The restart command reports success, yet the server never becomes healthy.

The cause is a startup rule in self-hosted Claude Managed Agents. `egress.gateway_enabled` (environment variable `CMA_EGRESS__GATEWAY_ENABLED`, default `false`) decides whether the server works with the egress gateway and accepts `environment_variable` vault credentials. If any other `egress.*` setting is set without `egress.gateway_enabled: true`, the server doesn't start.

The developer can restore `true`, or remove every remaining `egress.*` setting and go without `environment_variable` credentials. On Docker Compose the restart succeeds even if the server can't start, so the status needs a check:

```bash
docker compose restart cma-server
docker compose ps cma-server
```

The second command should show `healthy`.